**Q: Someone posted a proposal in our MCP working group and nobody has replied. I assumed silence meant it was dead.**

It means the opposite. Model Context Protocol (MCP) working groups begin decisions with lazy consensus, where silence is consent. The proposal is announced with a clear deadline, at least 5 days for minor items and at least 10 days for significant items. If no block is raised by that deadline, the proposal is accepted.

Any WG Member (a sustained contributor holding that group-level tier) may block it with a documented objection. A bare "no" is not enough, because the objection must propose alternatives or give clear criteria for resolution. A WG Member who disagrees with the proposal needs to raise that block before the deadline passes.